**Q: I just finished adding code-based grading to my Claude API prompt evaluation and ran it for the first time. The number seems middling. Is that bad? What score should I be aiming for?**

That first run gives you a baseline score, and the number isn't inherently good or bad. Code-based grading uses a program to check the format and syntax of the code Claude generates, and its score can be merged with a model grader's score. What matters is whether you can improve the result by refining your prompt. Change the prompt, for example by adding "Do not add any comments or commentary or explanation", run the evaluation again, and compare against the baseline. That comparison measures prompt engineering progress quantitatively instead of relying on subjective assessment.